# How to publish a new version of a skill with curl on the Claude API

These steps add a version to an existing skill through Create Skill Version, a beta method of the Claude API served at `POST /v1/skills/{skill_id}/versions`.

**1. Arrange the files.** Put everything you plan to upload under one top-level directory, and check that a SKILL.md file sits at the root of it. The API requires both conditions.

**2. Set two environment variables.** `SKILL_ID` holds the ID of the skill you are updating, and `ANTHROPIC_API_KEY` holds your API key.

**3. Send the upload.** The body is multipart form-data, and the files travel in `files[]`, a parameter that takes an array of files:

```bash
curl https://api.anthropic.com/v1/skills/$SKILL_ID/versions \
    -H 'Content-Type: multipart/form-data' \
    -H 'anthropic-version: 2026-10-21' \
    -H "Authorization: Bearer $ANTHROPIC_API_KEY" \
    -F 'files[]=@/path/to/file'
```

The key goes in an `Authorization: Bearer` header, and `/path/to/file` is a placeholder for the real location of a file.

**4. Read the result.** A successful call returns a `BetaSkillVersion` object. An example 200 response looks like this:

```json
{
  "id": "id",
  "created_at": "2024-10-30T23:58:27.427722Z",
  "description": "description",
  "name": "name",
  "skill_id": "skill_01JAbcdefghijklmnopqrstuvw",
  "type": "skill_version"
}
```

This response has six fields. `type` reads `"skill_version"`, `created_at` is a timestamp, and `skill_id` is a separate field from the object's own `id`. The remaining two are `description` and `name`.